# Design note: resource-named IDs in the Anthropic TypeScript SDK

A resource-named ID is a field whose name says what it identifies, such as `skill_id`, as opposed to a generic `id`. Across its December 2026 releases, the Anthropic TypeScript SDK moved delete responses and webhook events toward such names.

| Version | Date | Change |
|---|---|---|
| 1.21.0 | 2026-12-14 | Delete responses gained `skill_id`, `message_batch_id` and similar fields, and their `id` was deprecated |
| 1.21.0 | 2026-12-14 | Webhook event data gained named IDs such as `session_id`, and `data.id` was deprecated |
| 1.23.0 | 2026-12-18 | Claude Tag delete responses gained named fields, with `id` deprecated |
| 1.24.0 | 2026-12-21 | More delete responses received the same treatment |

New code should read the named field in each of these places and avoid the deprecated one.

Telemetry destinations went further than deprecation. Version 1.21.0 added `telemetry_destination_id` to their delete response and deprecated `id`. Two days later, 1.22.0 (2026-12-16) added support for telemetry destinations outside beta and removed the deprecated fields from the beta resource. From that release, the API's response to a delete has `telemetry_destination_id` instead of `id`.

The 1.22.0 cleanup had two other effects. The beta telemetry destinations resource stopped sending a beta value by default and took on the same fields as the generally available API. The health fields `last_error`, `last_error_at` and `last_success_at` also moved: they are found under `delivery_health.traces`, not directly under `delivery_health`.